**Q: I was sure that once an MCP server advertises `listChanged: true` for events, every client automatically hears when the event list changes. My client hears nothing. Is the server broken?**

Probably not, because delivery isn't automatic. In the MCP Events extension (SEP-3415, Final, created 2026-10-05), `notifications/events/list_changed` travels only on a `subscriptions/listen` stream, and only to a client that opted in, like the core `list_changed` notifications. You opt in through the `notifications` filter of `subscriptions/listen`, to which the extension adds one optional boolean:

```typescript
export interface SubscriptionFilter {
  // Other existing fields...
  /**
   * If true, receive notifications/events/list_changed.
   */
  eventsListChanged?: boolean;
}
```

Open a `subscriptions/listen` stream with `eventsListChanged` set to `true`. Without the stream, or without that flag, the notification does not reach your client.